Two installations are planned for a soil-analysis product whose agent uses async tools: one self-hosted Claude Managed Agents server calls the Claude API, and the other sends model calls through the company's model gateway. The developer hopes to reuse the same session-creation code on both and expects to see the agent write a script for its tool calls.

Neither expectation holds. On a self-hosted server, an agent with async tools makes each call itself instead of writing a script, so the first installation will show direct calls. The second installation needs different session code: with a model gateway, create sessions without async tools. The same instruction applies to a server that uses Amazon Bedrock in AWS GovCloud. The client should therefore know which inference setup a server has before it creates a session.